The Public Company module, labeled Part 2P, is one part of the cold-start-interview skill in the corporate-legal plugin from Anthropic's claude-for-legal repository. It takes 3–4 minutes and runs only when the user has activated that module. Its opening questions establish three basics: which exchange the company is on (NYSE, Nasdaq or other), when its fiscal year ends, and whether its filer status is large accelerated, accelerated or non-accelerated. Claude records the answers under `## Public Company` in the plugin config.